**A timing win still has to face the eval**

Seconds saved on a single request shape are enough to adopt caching provisionally in a Claude API workload, but they show nothing about quality. So after repeated cold and cached timings lead to keeping it, and it becomes part of the baseline, the eval gets its look. Where caching was newly switched on by the experiment, one uncached baseline runs in the first pass. This step, settling caching first, precedes the sweep over model, effort and thinking in a measured latency search.